**Prefix checks on thinking blocks in Claude Platform**

A thinking block holds reasoning that Claude produced at one point in a conversation. On Claude Platform, whenever a request returns such blocks to a model with preserved thinking, the API runs a prefix check. The *prefix* of a block is everything that stood before it: the `system` prompt, the `tools` definitions, and all earlier messages. That content is what the check compares.

The check exists because of what the reasoning is about. Claude wrote each block while looking at exactly that preceding content. Prompt caching is a useful comparison, but the consequence differs. With caching, a changed prefix merely misses the cache. With the prefix check, a change turns the thinking that follows it invalid.

Two kinds of alteration fail the check. The first is a change to `system`, `tools`, or an earlier message made after Claude produced a block. The second concerns the blocks themselves: a thinking block that sits between others and is omitted or relocated also causes a failure.

These models have preserved thinking and support prefix checks:

- `claude-fable-5-2` and `claude-fable-5-1`
- `claude-mythos-5-2` and `claude-mythos-5-1`
- `claude-opus-5-6` and `claude-opus-5-5`
- `claude-sonnet-5-6` and `claude-sonnet-5-5`
- `claude-haiku-5-5`

A failed check does not always surface as an error. Whether it returns a 400 depends on the model that receives the request, so defensive code is prepared for the 400 error and also for the case in which no error comes back.